When a hardcoded number in a valuation spreadsheet has no comment, nobody can verify where it came from. The workbook is then not ready for audit, it misses the requirements of the xlsx skill used for spreadsheet operations, and repairing it afterwards costs time. The remedy is to write the comment as each value goes in, never deferring it and never leaving "TODO: add source" as a stand-in. This is the rule that Anthropic's dcf-model skill, the discounted cash flow skill in anthropics/financial-services, gives Claude for every blue hardcoded input.